# Review Note: A Quarterly Report Drafted with AI

**Context.** A colleague plans to have Claude produce a recurring quarterly analysis. These comments apply the delegation diligence loop from Claude Academy's Claude 101 course, shown there in a video from Anthropic's AI Fluency for nonprofits course. The loop tests an AI on data you already analyzed, and your diligence in checking its capabilities feeds back into what you delegate later.

**Comment 1: widen the comparison.** Your notes from reproducing last quarter's analysis cover only what the AI produced. Add two more observations: how it approached the task, and how it communicated its findings. All three questions belong in the evaluation.

**Comment 2: confirm the data supports each breakdown.** You want results grouped by when participants enrolled, which is a cohort analysis. The course's example raises a warning here. Rio, a program director, found that the AI required enrollment dates in the data for cohort analysis and would otherwise try to infer them. He did not want inferred dates, so he noted those results for cross-referencing. Check that your dataset contains the dates before asking for this breakdown.

**Comment 3: keep ownership after validation.** Matching last quarter's answers gives you validated confidence for this quarter, but responsibility does not transfer to the AI. Before the report goes out, verify that the numbers are plausible given what you know about your programs. You remain accountable for the final report, and you should be transparent about AI's role in producing it.